**Q: I've been writing custom tools with the Claude Agent SDK and I keep wondering who decided that an image block looks like `type`/`data`/`mimeType`. Did Anthropic make this format up for the SDK? I'd like to read the full definition somewhere.**

The format isn't specific to the SDK. The content block shapes that a Claude Agent SDK custom tool handler returns, such as image blocks and resource blocks, come from the `CallToolResult` type in MCP, the Model Context Protocol. Custom tools are served to Claude through the SDK's in-process MCP server. The full definition is in the MCP specification at https://modelcontextprotocol.io/specification/2025-06-18/server/tools#tool-result.

The SDK languages still differ in what they pass along. For example, the Python SDK drops binary resources and audio blocks from a tool result and logs a warning.